The last step before a climbing gym's membership assistant can use its own S3 bucket is a connection check, and the check comes back with no verdict on the setup, only a message that Anthropic couldn't run the test. The developer starts wondering whether to tear everything down.

This is **Test setup**, in the Claude Console's **Connect storage** dialog for customer-owned storage in Enterprise Frontier Safeguards (EFS, in beta). Once the test passes, the bucket can be used in a workspace. For this particular message, the prescribed step is small: wait a few minutes, then run the test again. If the same message keeps showing on later attempts, the developer should tell the Anthropic account team.